Installing the Dataverse CLI, managing authentication, and registering the MCP server all happen in a setup that runs only once. A user triggers it by giving the agent the prompt "Connect to Dataverse" after the plugin has been installed. From then on, requests are simply goals stated in plain English. This is the getting-started path for the Microsoft Dataverse plugin in the Claude plugin marketplace.